Factory is a company founded in 2023 whose stated mission is to bring autonomy to software engineering. According to Anthropic's customer case study on the company, Factory builds AI-powered systems that it calls "Droids," and these Droids automate labor-intensive tasks throughout the software development lifecycle. Factory uses Claude, Anthropic's family of AI models, to power them.